**Retry, Start again, Ask Claude to continue**

These are the three choices in Resumable Messages (Claude Platform beta) for an unfinished turn with no usable resumption token.

- **Retry** resends an earlier resuming request with its token and blocks, and discards the later responses. It works only until that token expires, and server tools can run again.
- **Start again** sends the request with no token and without the turn's blocks. The turn's output is removed from the display.
- **Ask Claude to continue** sends a `user` message after the complete blocks, once the turn is prepared.

Stops with `end_turn` or `tool_use` have separate steps.